**Moving from the Claude API to a cloud provider: does extended thinking come along?**

*We might shift our Claude workload to AWS, Google Cloud or Microsoft. A colleague says `budget_tokens` is still in beta outside the Claude API. True?*

Your colleague is mistaken. Extended thinking, which sets a fixed thinking budget with `budget_tokens`, is stable on all of these platforms:

- Claude API
- Amazon Bedrock, including bedrock-runtime
- Claude Platform on AWS
- Claude Models on Google Cloud, both Anthropic managed and Google managed
- Microsoft Foundry

Stable status doesn't remove two limits. The feature is deprecated, meant for earlier models where adaptive thinking isn't available, and its supported models are `claude-mythos-preview`, `claude-haiku-4-5-20251001`, `claude-opus-4-6`, `claude-sonnet-4-6` and `claude-opus-4-5-20251101`.